**`web_search` versus `web_fetch` on an unmatched host**

`web_search` and `web_fetch` respond differently at runtime to a host that the environment does not permit. The setting is a Claude Managed Agents cloud environment with `limited` networking (beta header `managed-agents-2026-04-01`), whose `allowed_hosts` list applies to both tools. `web_search` drops results from a host that the list does not match. `web_fetch`, asked for a URL on that host, returns an error result with the code `url_not_allowed`.